**`EnvironmentWorker` / `AgentToolContext` and skills download**

`EnvironmentWorker` and `AgentToolContext` are SDK helpers for `self_hosted` Claude Managed Agents (beta) environments, and either one fetches the agent's skills into `{workdir}/skills/`, under the working directory. The fetch needs two things: a `client` and a `session_id`. A `cloud` environment requires none of this, because skills download automatically there.